Skiers at a mountain resort ask a Java chat assistant which lifts are open, and the code puts each question together in steps: start a message, mark it as coming from the user, add the text, finish. That chain stops compiling on the Claude API's Java SDK v3, which sends API version `2026-10-21`. `MessageParam` is now a union of one class per role, and both `MessageParam.builder()` and `toBuilder()` have been removed.

One factory method per role takes their place:

```java
// Java SDK v2
MessageParam message = MessageParam.builder()
    .role(MessageParam.Role.USER)
    .content("Which lifts are open?")
    .build();

// Java SDK v3
MessageParam message = MessageParam.ofUser("Which lifts are open?");
```

The method name carries the role, so there is no separate `role(...)` call. For a turn written by Claude, the factory method is `ofAssistant`, and for a system message it is `ofSystem`.